**The migration guide and the `claude-api` skill**

Anthropic's migration guide and the `claude-api` skill are two resources that help add Claude Fable 5 fallbacks across a codebase quickly. A fallback retries a request on Opus 4.8 after Fable 5's safety classifiers block it. Since the configuration has to be included on each API call, a codebase with many request-building paths needs the change in many places, which is the job these two resources speed up.